**I skipped the Vercel KV setup in the self-hosted sandbox quickstart. Will that make tool calls run twice and corrupt my session?**

It won't make the session wrong, but it will cost you extra sandboxes. In the Vercel self-hosted sandbox quickstart from anthropics/claude-quickstarts, Vercel KV is what lets the webhook function remember which sandbox belongs to which session. Without KV, every webhook delivery creates a fresh sandbox, so a session can end up with a duplicate runner, the `runner/runner.mjs` process that executes tools inside a sandbox. `SessionToolRunner` dedups tool calls, which is why the quickstart describes a duplicate runner as "wasteful, not wrong." Attaching a KV store enables reuse of a running sandbox.